**Lab notebook: does the score depend on the memory store?**

These illustrative entries follow an engineer who is validating an eval for an agent built on the Claude API. The agent has a memory store, and the planned tuning rounds will change how that store is used.

*Entry 1.* Plan: an ablation, in two directions. With the memory store disabled, the score has to drop. With it enabled, the transcripts have to show the agent really using it. The same test would apply to a tool or an instruction file.

*Entry 2.* The summary file shows a huge gap in favour of memory. Before believing it, I recomputed both headline numbers myself from the per-case `grade` values in the raw rows, since an aggregate field should not be taken on trust.

*Entry 3.* The gap vanished. The summary for the enabled run had summed grades over reps, while the disabled run's summary had averaged them. Mixing a mean with a sum, like mixing per-rep with per-case figures, is a known origin of phantom breakthroughs. Recomputed on the same basis, the two runs are almost level.

*Entry 4.* A nearly unchanged score with memory on or off means that this eval does not measure the memory store, so tuning against it would tell us nothing about that lever. I then read the enabled-run transcripts and found no use of the store in any of them.

*Entry 5.* Tuning is on hold. It resumes when disabling the store lowers the recomputed score and the enabled transcripts show the store engaging.